**We've built a fairly detailed Cowork dashboard, and I want to trace each tool approval back to the model response that asked for the tool. Which attribute does that, and why is it missing on some events?**

The attribute is `request_id` on the `tool_decision` event in Cowork's OpenTelemetry export (Team and Enterprise plans). It's the API request identifier of the model response that contained the tool call.

Three things can explain a gap. First, the version: Claude Desktop 4.16336.0 and later send `request_id` on this event. Second, the attribute is absent when the model response has no request ID. Third, it's absent when no model response contained the call. Treat `request_id` as optional in your queries so that those decisions aren't dropped.